The SFTP log on a host gives an incomplete picture of a Claude Desktop SSH remote session, because it doesn't show every file. Options on the `Subsystem sftp` line in `sshd_config`, such as `-R` for read-only access, likewise don't limit all of the session's file access. Claude Code reads and edits files on the host directly, and the Claude Desktop app can list and read files without the SFTP service. To record which files a session reads or writes, audit file access on the host itself, for example with `auditd` on Linux.